**`parentSettingsBehavior` as the fix for an `overridden` sandbox**

`parentSettingsBehavior` is a key in an SSH host's Claude Code managed settings. Setting it to `"merge"` is the first part of fixing the `overridden` sandbox status in a Claude Desktop SSH remote session, the status for a host whose settings replace or weaken the organization's policy:

```json
"parentSettingsBehavior": "merge"
```

The second part is removing `sandbox` values that conflict with the policy. If a policy helper supplies the host's settings, add the policy's sandbox settings to what the helper returns instead.